**Running Claude Science code in a sandbox on your PC's Ubuntu**

If your Windows PC has Ubuntu under WSL 2 (Windows Subsystem for Linux) and you want Claude Science to run sandboxed code there, open the Ubuntu terminal and run the **Add compute** command in it. Don't close that terminal, because it keeps you connected. A restart means running the same command once more. This method is called remote control, and its command comes from **Remote compute** at claude.ai/science.